Everything at a parcel-locker startup runs on Amazon Web Services, and the developer who wants to sort courier notes into fixed categories would like to keep it that way. The open question is which AWS route to Claude can return JSON in a predictable shape, since the team has not yet settled on one.

The feature to look for is structured outputs, which makes Claude's response follow a JSON schema sent with the request. It has stable status on all three of these: Amazon Bedrock, Amazon Bedrock (bedrock-runtime) and Claude Platform on AWS. The need for schema-shaped classification therefore does not force the choice between them. The developer can pick the route on other grounds, define a schema with fields such as category and sentiment, and use a supported model such as `claude-opus-5-6`.